An internal IT helpdesk bot lets Claude run diagnostics on office machines. Its developer guards execution with a list of forbidden programs, and keeps adding to it whenever a colleague thinks of another dangerous one.

For the Claude API's bash tool (`bash_20250124`), a blocklist is not sufficient. The `command` string is untrusted model output, so the handler applies an allowlist, which names the permitted executables and refuses everything else. It also rejects the shell operators `&&`, `|`, `;`, backticks and `$()`.

```python
import shlex

ALLOWED = {"ping", "df", "uptime"}
OPERATORS = ["&&", "|", ";", "`", "$("]

def permitted(command):
    if any(op in command for op in OPERATORS):
        return False
    parts = shlex.split(command)
    return bool(parts) and parts[0] in ALLOWED
```

This Python check is one layer. Permitted commands still run in an isolated environment, with timeouts, resource limits and logging.